**The four 400 codes of Resumable Messages**

`resumption_request_changed`, `resumption_token_invalid`, `resumption_token_unusable` and `resumption_token_required` are the codes that Resumable Messages, a beta feature of Claude Platform, attaches to its 400 responses. Each arrives on an error of type `invalid_request_error`, and a client reads it from `error.details.error_code`. They signal that the Claude API couldn't resume the turn. In that situation the API returns the error and leaves the turn alone: it doesn't start the turn over. Every code has its own cause and fix.